Farida's analytics team has a warehouse whose full schema dump runs to roughly 170,000 characters. Her MCP server exposes it through a tool named `get_schema`, and she wants Claude Code to keep the whole dump in the conversation. By default, Claude Code would save anything over 50,000 characters to a file.

She needs the exact shape of the tool entry that her server returns from `tools/list`. This one raises the tool's result size limit to 200,000 characters:

```json
{
  "name": "get_schema",
  "description": "Returns the full database schema",
  "_meta": {
    "anthropic/maxResultSizeChars": 200000
  }
}
```

The key `anthropic/maxResultSizeChars` sits inside the `_meta` object, next to `name` and `description`, and its value is a number counted in characters. Claude Code accepts values up to a hard ceiling of 500,000, so 200,000 applies as written.